An AI usage policy draft adapted to a legal team needs the team's recorded details first, so an empty practice profile halts the work. When `~/.claude/plugins/config/claude-for-legal/ai-governance-legal/CLAUDE.md` has not been filled in, Claude is told not to draft and to send the user to `/ai-governance-legal:cold-start-interview` instead. Reading that file always comes before any drafting. This rule belongs to policy-starter, a skill in the ai-governance-legal plugin of Anthropic's claude-for-legal repository.